PHP LSP is a plugin in the Claude marketplace that connects Claude Code to Intelephense. The plugin's listing calls Intelephense a high-performance PHP language server and sums up the plugin in one line: "PHP language server (Intelephense) for code intelligence." LSP in the name refers to this language-server integration, and the plugin's job is to supply code intelligence for PHP inside Claude Code.